**Q: Same eval, same harness, so the score gap between two Claude models is a fair capability comparison, right?**

Not until you have classified the failures per model. The harness is the code that runs each eval attempt, and sharing one doesn't guarantee equal treatment. If a failure mode is triggered by only one model, such as a tool-calling convention that the harness rejects from that model, you are looking at a harness bug that confounds the comparison. It is not a capability difference.

So when a `/claude-api hillclimb` loop compared models, sort each model's failures before quoting any gap. Then report the gap twice, once with the affected attempts included and once with them excluded, so readers can see how much of the difference the bug accounts for.